**We run Claude Code on Amazon Bedrock. I figured `request_id` stays empty there since Bedrock doesn't send a `request-id` header. Still true?**

Not on Claude Code v2.1.282 or later. The `request_id` attribute on Claude Code's OpenTelemetry events is the server-assigned ID of the API request, normally read from the `request-id` response header, with values such as `req_011...`. When a response lacks that header, as on Amazon Bedrock, the value comes from the `x-amzn-requestid` header instead, and that fallback needs v2.1.282 or later.

You'll find `request_id` on `api_request`, `api_error`, `api_refusal`, `assistant_response`, `api_response_body`, `tool_result` and `tool_decision` events, provided the response carries one of the two headers.